EvenUp has a feature that totals what a personal injury case is worth on paper, working from records that its pipeline has already extracted and validated. For smaller cases, defined as under 150 pages, a single Claude Opus pass beat a longer chain. Anthropic's case study on EvenUp, which names Opus 4.8 as the model handling the company's deepest reasoning, reports that this lifted accuracy on past medical expense totals by 14 points.